**I clicked Create agent in the self-hosted Claude Managed Agents console but can't see where to chat. Where does the conversation happen?**

On a session's page, which comes a few clicks later. In the console on your self-hosted Claude Managed Agents server, the whole sequence runs like this:

1. Select **Agents** in the sidebar and click **Create agent**.
2. Pick a starting point, such as **Blank agent**, and enter a name.
3. Click **Create agent** again to confirm. The agent's page opens.
4. Click **Start session**, select an environment, and click **Create session**.
5. On the session's page, type into the box at the bottom and send.

For a blank agent, select an environment that a worker is polling, since built-in tools such as `bash` run on a worker.